# MCP_INSPECTOR_DAEMON_DIR and the directory lookup order

`MCP_INSPECTOR_DAEMON_DIR` is the first setting that the MCP Inspector's mcpdo tool (v2) consults when choosing the directory for its background daemon, `mcpdod`. The full order is:

1. `MCP_INSPECTOR_DAEMON_DIR`
2. `MCP_STORAGE_DIR`
3. `~/.mcp-inspector`

The daemon's Unix socket lives in the chosen directory, so the path length matters. A socket path beyond the platform's limit, about 104 bytes on macOS and 108 on Linux, is refused up front, and the error names the variable you need to shorten.